Sign-ups at a language school have dropped, and Wen, the school's analyst, needs to find out which traffic fell away and whether the course pages are still being found by the search engine.

The `analytics-search` component of OG Ads Manager, a plugin in the Claude marketplace, is the part that applies. Its listing says it covers Google Analytics 4 and Google Search Console with Opus Growth. The topics named include traffic and key events by channel, source and landing page, as well as organic queries and pages, index status and sitemaps. Organic here means unpaid search results.

Wen can break traffic and key events down by channel, then by source and landing page, to locate the drop. Index status and sitemaps address her second question about the course pages. According to the OG Ads Manager listing, data reads like these run without a preview.